**Finding connector requests still awaiting a decision**

Requests for connectors carry one of three statuses, `pending`, `approved` or `denied`, along with who decided. Claude Enterprise's beta Connectors API (Admin API; not for organizations with HIPAA readiness enabled) reports them as one entry per connector that current members asked for, at `GET /v1/organizations/connector_requests` or, for a single one, that path plus `/{directory_connector_id}`. Each separate ask by a current member is listed by adding `/requesters`.

```bash
curl --fail-with-body -sS \
  "https://api.anthropic.com/v1/organizations/connector_requests" \
  -H "x-api-key: $ANTHROPIC_COMPLIANCE_ACCESS_KEY" \
  -H "anthropic-version: 2026-10-21" \
  -H "anthropic-beta: ce-connectors-2026-09-16"
```